**Our on-call got paged twice for what looks like one `external_key.failed` notification from Anthropic. Bug on their side?**

Repeated delivery is expected behavior. An organization webhook endpoint (the feature is in beta on the Claude API) might receive the same event more than once. The copies are easy to recognize: each has the same event `id`, and that value also appears in the delivery's `webhook-id` header.

Compare the IDs of the two deliveries. If they match, it was one event sent twice, and your receiver should have discarded the second copy. Record each `id` that you process and skip any that you have already seen, while still returning a `2xx` status so the attempt doesn't count as failed.